Service accounts are the non-human accounts of a Claude organization, as Claude Platform OAuth (beta) defines the term. One of them has a specific job for your app: the operator service account. Your back end authenticates as this account in order to bill a customer. It belongs to your own Claude organization, meaning your company's organization account with Anthropic.